How much did a session's subagents cost, and how much was saved compared with running every one of them on a single model? The Abo Fles plugin from the Claude marketplace answers both questions in one report, which gives real tokens and dollars along with a unit index per model and side (an agent's role, such as Verify). Its listing names the command:

```
/bill
```